An insurance startup receives claim packets as PDFs and photos, written in several languages. Its developer wants to process the backlog in bulk, point each answer back to the text it came from, and measure input size before sending, all through a Google Cloud project.

That workload fits Claude Models on Google Cloud (Anthropic managed), the Claude API operated by Anthropic with Google Cloud handling access and billing. Both the Messages API and the Models API are offered there. PDF support, vision (images) and multilingual support cover the packets, batch processing covers the backlog, and citations and token counting cover the remaining two needs.

The Files API, search results, fast mode, data residency and message streaming, including fine-grained tool streaming, are available too. None of these carries a beta label. Each feature page's **Availability** section shows which models support it.